BigFinance Bench is the benchmark of a customer quoted on Anthropic's Claude Platform page. The customer reported that Claude Opus 5.5, at its lowest effort setting, beat Opus 5 at high effort on it with about 60% fewer output tokens. Effort is the setting for how hard Claude works on a task. The customer added that the answers of Opus 5.5 are shorter and better structured and its slides denser, more in line with industry standards.